# Annotated listing: a GitHub agent in Python, read in two halves

This Python SDK listing for Claude Managed Agents splits GitHub setup between an agent (model and tools) and a session (one run in a container).

**First half: the agent holds no secrets.**

```python
import os

agent = client.beta.agents.create(
    name="GitHub Agent",
    model="claude-opus-5-6",
    mcp_servers=[{
        "type": "url",
        "name": "github",
        "url": "https://api.githubcopilot.com/mcp/",
    }],
    tools=[
        {
            "type": "agent_toolset_20260401",
            "default_config": {"enabled": True, "permission_policy": {"type": "auto"}},
            "configs": [
                {"name": "web_fetch", "enabled": False},
                {"name": "web_search", "enabled": False},
            ],
        },
        {"type": "mcp_toolset", "mcp_server_name": "github"},
    ],
)
```

GitHub MCP tools need both declarations. `mcp_servers` names the server and gives its URL, and the `mcp_toolset` entry points back to it through `mcp_server_name: "github"`. Beside it sits the built-in `agent_toolset_20260401`, switched on by default with an `auto` permission policy, while `configs` turns off `web_fetch` and `web_search`.

**Second half: the session supplies the repository and both credentials.**

```python
session = client.beta.sessions.create(
    agent=agent.id,
    environment_id=env_id,
    vault_ids=[vault_id],
    resources=[{
        "type": "github_repository",
        "url": "https://github.com/owner/repo",
        "authorization_token": os.environ["GITHUB_TOKEN"],
        "checkout": {"type": "branch", "name": "main"},
    }],
)
```

The repository is attached here, at session creation, and not in the agent definition. Two distinct credentials enter in this call:

- `authorization_token` is the repo clone token. It authenticates `git push`, which travels through Anthropic's git proxy.
- `vault_ids` attaches a vault, a credential store that here contains the GitHub MCP OAuth credential. That credential authenticates MCP tools such as `create_pull_request`.

One does not stand in for the other, so an agent that pushes a branch and then opens a pull request uses both.